**Wallet and position error handling in tres-asset-balance-validation**

The tres-asset-balance-validation skill (TRES Finance plugin for Claude Code) gives Claude three rules for awkward wallets and positions while it compares TRES Finance with DeBank. If an empty token list comes back for a non-empty wallet, the wallet is flagged as suspicious. A non-EVM wallet is skipped and listed under "Skipped wallets". When a DeFi position's ID cannot be extracted, that position is skipped rather than crashing the run.